**Bucket lifecycle rules: a two-stage expiry for Sealed Safety Data**

The bucket's own lifecycle rules are what expire Sealed Safety Data when Enterprise Frontier Safeguards (EFS, in beta) uses customer-owned storage on Google Cloud Storage. They act on each object in two stages. First, the object is deleted after it's 28 days old. Second, it's permanently removed at least a day later. Customer-owned storage is the EFS option that keeps this data in a bucket inside your own cloud account.